Finished edits don't close out a move to a newer Claude model. The developer still has things to confirm personally, typically that integration tests pass, that prompts written to control length still do their job, and what the new cost and rate limit baselines are. Those items arrive as a closing checklist from `/claude-api migrate`, the model migration subcommand of the `claude-api` Agent Skill bundled with Claude Code.